The system prompt behind a recipe publisher's editing agent was tuned on Claude Opus 4.8, along with a set of helper tools and output checks. Now the team is moving to Claude Fable 5 and intends to carry everything over untouched.

Two reviews are worth doing first. Claude Fable 5 has several behavioral differences from Claude Opus 4.8, so the prompts and the scaffolding (the tools and code around the model) might require updates. Longer turns by default are one such difference.

The second review asks what can go. A capability improvement of this size is a good reason to re-evaluate which instructions, tools, and guardrails are still needed. The developer can go through each rule, helper tool, and check in the editing agent and ask whether Claude Fable 5 still requires it.